**Q: A teammate says User Profiles still isn't generally available in the Anthropic Java SDK. Is that right?**

A: That's out of date. Version 2.74.0 of the Anthropic Java SDK, released on 2026-10-20, made User Profiles generally available. The same version added workspace rate-limit updates to the Admin API, and it added two fields, `data_refreshed_at` and `has_more`, to analytics report pages.

A second release went out on 2026-10-20 as well. Version 2.75.0 added organization webhook endpoints and user profile enforcement events, so code that needs those events requires 2.75.0 rather than 2.74.0.